Cached conversation history does not carry over when a declined request moves between Claude models, since each prompt cache belongs to a single model. The second attempt therefore writes the conversation into the new model's cache. Claude Platform offers a way to have the portion that had been cached already billed at the read price instead, a rate that varies from model to model. The mechanism is named fallback credit.